Timing governs what `httpx2.alias_httpx()` does. This function, which points `httpx` and `httpcore` at their forks `httpx2` and `httpcore2` for applications on the `anthropic` Python SDK 1.x, raises `RuntimeError` when either `httpx` or `httpcore` was imported before it ran. Its place is therefore the very top of the application's entry point. Repeating the call is harmless: the second invocation is a no-op.

```python
import httpx2

httpx2.alias_httpx()
httpx2.alias_httpx()  # second call: no-op
```